A chief of staff at a logistics company keeps a running list of when new Claude capabilities reach the plan her company pays for. Colleagues have been asking whether Claude can now take on several connected pieces of work at the same time, and she needs a date and a status to put in the weekly update.

Anthropic's Claude changelog answers this in an entry dated November 30, 2026, titled "Projects is now in beta on Team and Enterprise." It announced that the new Projects, where Claude runs related work as parallel threads, had entered beta on those two plans. For her update, the accurate line has three parts: the feature is the new Projects, the status is beta, and the plans named are Team and Enterprise. The changelog files the entry under the IT and admins department.